A volunteer coordinator at an animal shelter has two jobs this week. One is to revise an interactive orientation presentation that already exists at my.idecide.com, and the other is to start a fresh one for foster families. She wonders whether a single tool handles both and how it would know which job she means.

The myiDecide Builder plugin from iDecide Interactive, listed in the Claude marketplace, includes a skill named `idecide-presentation-builder`. This skill builds or edits interactive myiDecide presentations directly in the myiDecide Builder at my.idecide.com, so both jobs fall within its scope. It sorts out which is which by running a full intake. As part of that intake, it asks whether she is building a new presentation or editing one, and it creates the new presentation. She would answer "editing" for the orientation and "new" for the foster families.